**Got throttled for scaling too quickly on the Claude API. How big can each increase be from here?**

One step per minute at most. The step is the amount that a ramp limit (the cap on how fast your token usage on a model can grow) lets you add on top of your recent per-minute peak. No universal value exists, since the step varies by model and can change. Read the 429's error message, which usually states the step together with your current ramp limit and your rate limit. "Usually" matters here: your code shouldn't depend on those values always being present. First hold traffic at a level where requests succeed, and only then start increasing it.